**My driver can read window titles and the clipboard. Can I pipe those straight into another service, or save them as verified data?**

Not without checking them. When you run the Anthropic TypeScript SDK's beta computer toolset (`computer_toolset_20260801`) through your `BetaAbstractComputerToolset20260801` subclass, treat the screen as untrusted. Never execute, store as trusted or forward screen contents, window titles or clipboard text unchecked.

The rule exists because a page, a document or a message shown on the desktop can try to make the model type into the wrong window or trigger consequential actions. Apply it before you run a driver against anything but a throwaway machine, alongside the other two safeguards: isolating the desktop in one container or VM per session, and gating consequential actions with the `confirm` approval callback.